**Target is 3 seconds. One config came in under it in one pass and over it in another. Did it hit the target? (Claude API workload, comparing on our eval.)**

That depends on a definition that belongs on paper before any comparison. When a measured latency search (many latency changes weighed on an eval) has a target, its first decision rule states what "meets the target" means. One example definition is that the point estimate is under the target in every pass, a pass being one interleaved run of the configurations over the same tasks. Under that definition your configuration misses, because one pass was above 3 seconds. If you never wrote a definition and add one now, record the reason beside it in the report.